Waiting for a memory cleanup job in Claude Managed Agents can take anywhere from minutes to a few hours, depending on how many session transcripts were supplied. Because the job, called a dream (research preview), runs asynchronously, an application fetches it repeatedly until it is neither `pending` nor `running`. In Python the method for this is `client.beta.dreams.retrieve`:

```python
while dream.status in ("pending", "running"):
    time.sleep(10)
    dream = client.beta.dreams.retrieve(dream.id)
    print(f"status={dream.status} input_tokens={dream.usage.input_tokens}")
```

This example pauses 10 seconds between requests and reads token consumption from `dream.usage.input_tokens`.